**Clearing a developer's Claude Code data without leaving new prompts behind**

Prompts typed into a terminal session that stays open get saved after a purge, so all terminal and editor sessions of Claude Code must be closed first, with Claude Desktop fully quit. The work happens under the developer's own sign-in, and it repeats per environment; Windows and WSL, for instance, each need it. Background sessions are halted with `claude daemon stop --any`. To review and confirm the deletion plan, leave out `--yes`; otherwise, on v2.1.288 or later, the sequence is:

```bash
claude daemon stop --any
claude purge --all --yes
```